When a request to `claude-opus-5-6` is rejected with status 403 on Claude Models on Google Cloud (Google managed), one thing to inspect is the Google Cloud project itself. A project with data sharing switched off and no zero data retention approval for that model gets this error. Satisfying either condition is enough for this requirement. It applies to any code that calls Claude Opus 5.6 on this offering, including a first test written with the Anthropic SDK or cURL.